`/math-proof:siege` in Claude Code's math-proof plugin accepts eight setting names: DIR, ESC_ROUND, WAVE, WAVE_DEEP, MAX_ROUNDS, MIN_ROUNDS, REFINE_STEPS and MAX_COMMIT. A leading token with any other name of two or more capitals and underscores and a whole-number value is an error. The skill then tells Claude to say the name is not a setting, list the accepted names, explain that a problem containing such a token can be given as a file path instead, and stop before creating anything.